**Checksum and size for chat attachments, without downloading first?**

*Quick one. Does the Compliance API messages response give me a hash or byte count for files?*

Yes, both. In the example response for Get chat messages (Claude Enterprise, Compliance Access Key with `read:compliance_user_data`), an entry in `files`, the array of attachments, carries `id`, `filename`, `mime_type`, `size_bytes`, `md5` and `created_at`:

```json
{
  "id": "claude_file_01UaT9wBcDfGhJkLmNpQrSv7",
  "filename": "dashboard_mockup_v1.pdf",
  "mime_type": "application/pdf",
  "size_bytes": 482133,
  "md5": "56367e4d2705cc9c025ad07424e944f0",
  "created_at": "2026-04-10T08:09:10Z"
}
```

Entries in `generated_files`, the files the assistant created through tool use, carry `id`, `filename`, `mime_type`, `size_bytes` and `md5` in that example. They show no `created_at`, so avoid making that field required when you parse generated files.